Five winners a day, for ten days, beginning on or about May 27, 2025: that was the schedule Anthropic laid out for picking prize recipients. Selection was random, and the pool consisted of all eligible entries that had been received. The schedule belonged to the Official Rules of the Claude 4 Invite Sweepstakes, a promotion in which Claude.ai users earned entries through referrals.